Before inviting someone to a Claude Enterprise organization through the Admin API, check what the invite contains. If it gives the `managed` role, or names any groups in `rbac_group_ids`, the Enterprise Admin API key sent to `POST /v1/organizations/invites` needs two scopes: `write:rbac_groups` and `write:members`. A plain `user` invite that assigns no groups calls for `write:members` only.